**Decision guide: does the Juro contracts listing fit your team's work in Claude?**

*Who would use it?* Juro aims its MCP server at any business user who has to deal with contracts or contract data. If colleagues on your team fit that description, they are within the stated audience.

*What would they be adding?* Juro contracts, found in the Claude marketplace, connects Juro's MCP server to Claude. Its purpose is to give direct access from Claude to contract intelligence, which is Juro's term, so that contracts can be queried and worked on across their lifecycle.

*Which operations are on offer?* Compare your needs with the seven tools, meaning the named operations that the listing shows for the server:

- `create-contract`
- `download-document`
- `fetch`
- `graphql-search`
- `request-upload-url`
- `update-smartfields`
- `upload-document-version`

The listing supplies these names without descriptions or parameters.

*What does the vendor say you gain?* Juro makes three claims for the connection. It says that contracts get agreed faster, that frontier AI is brought into your contract repository, and that business colleagues can work in the AI platform they prefer. Its closing invitation is: "Connect Juro's MCP server with Claude to agree contracts faster today." The speed claim is Juro's own, and the listing attaches no figures to it.

*How do you begin?* The listing carries an "Add to Claude" button, which opens in a new tab.